Two teams at an agency each handled part of the Claude Desktop setup on Windows. One wrote the Claude for Government address into each user's part of the registry. The other later added a single machine-wide value. Since then, the app behaves as if the address were never set.

Claude Desktop does not combine the two hives. Once any value exists under `HKLM\SOFTWARE\Policies\Claude`, the app ignores `HKEY_CURRENT_USER` entirely, including a `bootstrapUrl` stored there. That key is the address that points the app at Claude for Government.

Every policy value should be kept in the same hive as `bootstrapUrl`. For a fleet, the teams should write `bootstrapUrl`, `disableDeploymentModeChooser`, and `deploymentMode` together as `REG_SZ` values under `HKLM\SOFTWARE\Policies\Claude`. Under `HKEY_CURRENT_USER`, the app would also ask each user to allow the gateway address after sign-in.